**Take the suggestion, push back or stop and think: a guide from three hackathon winners**

The top three finishers in Anthropic's Built with Opus 4.7 hackathon each offered advice drawn from their own builds. The advice fits different moments in a project.

**When a first instinct may not be the only option.** Bedirhan Keskin, who built the medical training tool Medkit, was inclined to self-host its voice engine. Claude proposed a cloud provider in order to move faster. He recommends working with Claude as a thought partner, not just a coding agent. "What I value most about Claude is it's not just a code generator, but a thought partner helping me see options I'd otherwise miss," he said.

**When Claude says there is not enough time.** Alexis Chapellier, builder of the electronics repair tool Wrench Board, recommends pushing back. "During the hackathon, Claude told me several times that this or that wouldn't fit in the time available. In reality, I had plenty of time," he said. "You have to know how to tell it, I'm going to try anyway."

**When the idea is still forming.** Chapellier also advises going deep in the brainstorm. He structures brainstorming and planning with the Superpowers skills framework, starts in Claude Design, and passes the project to Claude Code with the built-in button that shares it directly.

**When the urge is to start coding.** Paula Vásquez-Henríquez, creator of the teaching environment Maieutic, gave the rule "Think before you build." She said hackathon week showed her that the gap between understanding a problem and shipping a tool for it has collapsed. Afterward, University of Houston researchers reached out about co-authoring a paper, and she was putting her prize credits toward developing Maieutic further.